To check whether Anthropic's emails about new features, tips, and occasional offers were switched on or off for a Claude Enterprise organization, look in that organization's audit log or in the Compliance API. Both hold a record of every change made to the switch that controls those emails, which is named "Email updates from Anthropic" and can be changed by Owners, Primary Owners, and members whose custom role includes Owner access.